A home-brewing recipe advisor samples its debugging: extra checks switch on for one request in ten. Its developer plans to treat the Claude API's explanation of prompt cache misses the same way. Sampling does not suit cache diagnostics, the feature that compares a request with the previous one and reports where they diverged.

The comparison depends on a stored fingerprint of the earlier request, and the `diagnostics` object is itself the opt-in. The API stores nothing for a request that omits the object. A sampled tenth call would point at a ninth call that left no fingerprint behind.

The object belongs on every turn. The first turn sends `"diagnostics": {"previous_message_id": null}`, and each later turn sends the previous response's `id` in that field. This holds on both platforms where the feature is stable, the Claude API and Claude Models on Google Cloud (Anthropic managed), with supported models such as `claude-sonnet-5-5`.